The name `"bash"` on a custom tool does not give that tool any special status in the Claude API. A definition written by the developer that merely uses this name is treated as an ordinary user-defined tool, and it lacks the built-in behavior of Anthropic's bash tool. The Anthropic-defined version is obtained by declaring its `type` together with the name:

```json
{"type": "bash_20250124", "name": "bash"}
```